**Q: Terraform and our CI both need to call the Claude apps gateway admin API for spend limits. One shared key okay? And can I hand out look-but-don't-touch access?**

Give each its own key. The admin API accepts an `x-api-key` header matching a key you've configured, and every key carries an `id` that appears in the audit log as `admin-key:<id>`. With separate keys for Terraform, CI, and each other automation, the log shows which one acted.

Access depends on the list the key is in. Keys in `admin.write_keys` have full access, and keys in `admin.read_keys` are limited to `GET` requests, which covers your read-only case. In curl, the header looks like this:

```bash
-H "x-api-key: $GATEWAY_ADMIN_WRITE_KEY"
```